**Q: How do I filter group DMs out of my Claude Tag channel list? I assumed there'd be a flag or a distinct ID prefix.**

Neither exists. A Slack group direct message's ID has the same form as a channel's, and no field in the Claude Tag API (beta, Claude Enterprise organizations only) marks an item as a group direct message. When Claude is used in one, that use sets it up like a channel: it has an ID, appears in lists and can be read.

What does identify one is the error message of a rejected change. If an update to its settings returns `400`, for example, the message shows that it's a group direct message, and your code can note that and skip it afterward.